**One subagent does a long research task while another calls my custom lookup tool. The lookup sits unanswered for ages in Claude Managed Agents. What am I doing wrong?**

Most likely your handler runs only on `session.status_idle`. A Managed Agents (beta) session turns `idle` only when none of its threads is `running`, so the busy researcher holds that event back, and it can come long after the other subagent's call. The call itself is visible much sooner: the server cross-posts the subagent's `agent.custom_tool_use` event to the primary thread at `/v1/sessions/{session_id}/events/stream`. Act on the call as soon as that event arrives, and return the output with `user.custom_tool_result` and its `custom_tool_use_id`.